**`BetaConnectorRequest`**

`BetaConnectorRequest` is the object that represents a Connector Request in the Claude API's Connectors API, a beta API for Claude Enterprise organizations only. Its `type` is `"connector_request"`. The object collects the requests that an organization's current members made for one directory connector, so several members asking for the same connector are gathered in one object. It carries no ID of its own. A caller addresses it by `directory_connector.id`, the ID of the connector's listing in the connector directory.